A freelancer reworks how a school-bus routing assistant orders its Claude API prompts so that the static district rules can be cached. She plans to hand over the code change with a note saying "trust me, it's cheaper now." The district's in-house developer has no usage history to confirm that.

The handover should include a cache probe alongside the prompt-caching diff. The probe is a scratch script that sends one representative request twice, byte-identical, prints `input_tokens`, `cache_creation_input_tokens`, `cache_read_input_tokens` and `output_tokens` for both, and exits non-zero if the second request read nothing from the cache. The in-house developer runs it on the old code, applies the diff, runs it again and compares the meters himself. Both runs spend real tokens, and if the assistant's tools change route data they should target a scratch environment.